**Two Kinds of Autosheet Work Compared**

The listing for Autosheet, the Claude marketplace plugin for Google Sheets, sorts its capabilities into everyday tasks and row-by-row bulk processing with AI.

| | Everyday tasks | Row-by-row bulk processing |
|---|---|---|
| Typical objects | Formulas, charts, cells, ranges and sheets | Datasets, catalogs, content and leads |
| Stated speed | No figure is given | Up to 1,000 rows per minute |

**Everyday tasks** concern how a spreadsheet calculates, looks and is arranged. Autosheet can create, fix and explain formulas. It builds charts, pivot tables, analyses, reports and dashboards, and it formats and styles anything from cells and ranges to entire sheets. This group also covers cleaning up data and restructuring it into organized rows, columns and sheets, as well as merging multiple spreadsheets into a single one.

**Bulk processing** applies AI to one row after another. The listing's speed figure of 1,000 rows per minute is an upper limit, since it is stated as "up to". Five uses are named:

- Large datasets can be classified.
- Product catalogs can be enriched and categorized for e-commerce and merchandising.
- Content can be generated, rewritten and translated at scale for SEO (search engine optimization) and localization.
- Leads can be enriched and scored for sales outbound through bulk web search.
- Messy data can be cleaned, standardized and deduplicated.

Cleaning appears in both groups. The everyday version is paired with restructuring data into rows, columns and sheets, while the bulk version is paired with standardizing and removing duplicates.